Text files (`.md` or `.txt`) in a skill are readable by Claude without **Advanced file analysis in Chat**, the feature that Claude needs in Chat for a skill's Word, Excel and PowerPoint files. This applies to Claude Desktop in Claude for Government. A skill author should therefore save reference material as text wherever the layout of that material doesn't matter.